**Plan review: a tiered rollout of custom roles on Claude Enterprise**

*Proposal under review:* move a Claude Enterprise organization to role-based permissions using three tiers of custom roles, each assigned through a group. The reviewer's comments follow.

**1. The tier definitions are sound.** The proposal uses "Full Access" with all features, "Standard Access" with most features, and "Restricted Access" with minimal features. This matches the tier-based pattern, one of the common role structures on Enterprise plans.

**2. Remove the overlapping membership.** The proposal places some members in both the Standard group and the Restricted group, expecting the second group to cut back their features. In the tier-based pattern, every member goes into exactly one group, and that group maps to one tier. Permissions from custom roles are also additive, so a second role adds its grants to those of the first. That behavior lets a base role and additive roles combine cleanly without conflicts, but it does not make "Restricted Access" a way to subtract. Members who should have minimal features belong only in the Restricted group.

**3. "Full Access" can't exceed the tool policy.** The proposal assumes that the top tier can open up connector access that the organization-wide tool policy doesn't allow. Connector grants in a role only narrow access inside that policy and never widen it. Review the policy under Organization settings > Connectors before settling the connector grants for any tier.

**4. Add a backup step.** The schedule moves straight to changing members with no record of the starting state. Before any change, export a CSV of current members from Organization settings > Members. It serves as the reference for restoring access if something goes wrong during migration.